An online tutoring company already reaches its lesson-plan server from claude.ai through a Claude Enterprise MCP tunnel. To prepare for exam season, an engineer deploys a second install of the same tunnel on a new cluster. Following her old notes, she nearly asks an Owner to add the lesson-plan connector again.

That request is unnecessary. For another install of an existing tunnel, skip each server that already has a connector, and add one only for a server that has none.

Testing changes too. A member asks Claude to use a tool, and the engineer reads the new install's own proxy log within 2 minutes, with `kubectl` pointed at the new cluster:

```bash
kubectl -n mcp-tunnel logs -l app.kubernetes.io/component=gateway \
  -c mcp-proxy --prefix --tail=-1 --since=2m | grep "request completed"
```

They repeat the test until this install's log shows `request completed` with status `200` or `202`.